**I found a handy helper by digging through the Anthropic TypeScript SDK's code. It's exported but not documented anywhere. Is it safe until the next major release?**

Don't count on it. Backward compatibility in `@anthropic-ai/sdk` is taken seriously so that you can rely on smooth upgrades, and the package generally follows SemVer (semantic versioning). Library internals are an exception, though: anything that is technically public but not intended or documented for external use may change incompatibly in a minor version. An exported, undocumented helper like yours can fall into that group. A minor version may also contain breaking changes that aren't expected to affect the vast majority of users in practice, or changes that touch only static types without breaking runtime behavior.